# `billing:attribution` compared with the deprecated `org:billing_attribution`

Two billing scope names exist in Claude Platform OAuth, which is in beta and might not be suitable for production use. The current one is `billing:attribution`. It requests a connection through which your app bills a customer's Claude organization for the Claude API requests that customer directs it to make, and it goes in the request alone or with `offline_access`. The other, `org:billing_attribution`, is deprecated, and `billing:attribution` is its replacement.

An app that still has connections approved under the old name sees different behavior around revocation at `https://auth.claude.com/v1/oauth/revoke`.

| Situation | Approved with `billing:attribution` | Approved with `org:billing_attribution` |
| --- | --- | --- |
| An access token is sent as `token` | The connection ends, and so do all of its tokens | Only that token ends; the connection stays |
| `connection_id` (an `ocon_` ID) is sent | That connection ends | That connection ends |
| `user_profile_id` (a `uprof_` ID) is sent | All of the app's connections on the profile end | All of the app's connections on the profile end |
| Access token after the connection has ended | Stops working | Might work until it expires |

The practical consequence is in the first row. Code that unlinks customers by revoking their access token leaves deprecated-scope connections in place. Sending `connection_id` or `user_profile_id` ends a connection of either kind.

Once a connection has ended, the Claude API refuses requests that bill that customer and returns `user_profile_billing_not_authorized`. A deprecated-scope access token that still authenticates is therefore not proof that the unlink failed. Access tokens last up to 1 hour, which bounds how long it might linger.